**`query_engine.query` in the Claude Cookbook LlamaIndex RAG notebook**

`query_engine.query` sends a question to the indexed documents in the Claude Cookbook notebook "RAG pipeline with LlamaIndex" (Python, March 1, 2024), which configures Claude Opus 5.5 as its LLM. The test question concerns a Paul Graham essay, and `print(response)` displays the answer. The notebook's sample output draws on the essay: before college the author worked on writing (short stories) and programming (first programs on an IBM 1401 in 9th grade).

```python
query_engine = index.as_query_engine(similarity_top_k=3)
response = query_engine.query("What did author do growing up?")
print(response)
```